**What's the worst that could happen if sandbox code in Claude Managed Agents gets hold of a Claude API credential through a vault?**

It could act as you on the Claude API. Storing a Claude API key or access token in a vault hides its value, yet code in the sandbox can still use it to call the API directly and do whatever the credential allows: start sessions, delete sessions, run web search and web fetch. Those calls fall outside the agent's tool settings, approvals, and budget. So don't give the agent either kind of credential. In a `limited` environment of Managed Agents (beta), such calls work only if `allowed_hosts` lets the sandbox reach `api.anthropic.com`, which makes that host worth checking for.